A nursing student who quizzes herself with Claude for Android has been told by a classmate that her app looks out of date. She is willing to fix it but doesn't know where to begin, and she has been staring at her home screen wondering which icon to press.

The starting point for a manual update of Claude for Android is the Google Play Store app. Once it is open, the first thing to tap is the profile icon, located at the top right of the screen. Those two moves put her on the path, and three more finish it: she taps "Manage apps & device," then "See details" under Updates available, and finally "Update" next to Claude for Android. This manual route is the one to try when the latest features aren't appearing.